**Q: Which Kubernetes Secrets belong to a Helm install of a Claude Enterprise MCP tunnel? I want to know what each holds before deleting.**

Five names can appear:

| Secret | Contents |
| --- | --- |
| `mcp-tunnel` | The certificate authority (CA) and server certificate that setup stored |
| `tunnel-connect` | The connect token |
| `tunnel-setup` | The setup token |
| `tunnel-ca` | A CA you supplied yourself |
| `tunnel-tls` | A server certificate you supplied yourself |

Your cluster may not match this table exactly, since replacing a connect token or your own CA changes the Secret's name. List what is actually there:

```bash
kubectl -n mcp-tunnel get secrets
```

In the output, identify the `mcp-tunnel` Secret plus each Secret you created for a token, a CA, or a certificate.